Six engineers at a logistics startup share one repository, and their lead wants everyone drawing add-ons for their coding assistant from the same place. She also wants to try an unfinished add-on that lives on a side branch in git.

Two Claude Code releases cover these needs. Version 2.0.12 introduced plugins, which extend Claude Code with custom commands, agents, hooks and MCP servers from marketplaces. That release included repository-level plugin configuration through `extraKnownMarketplaces`, meant for team collaboration, so the configuration sits at the level of the shared repository.

The side branch is handled by version 2.0.28, which added branch and tag support for git-based plugins and marketplaces. It uses fragment syntax, with the branch written after a `#`:

```
owner/repo#branch
```

Tags are supported along with branches, for both plugins and marketplaces that are based on git.